**`/commit` creates an empty commit**

`/commit` is the slash command in Anthropic's Commit Commands Plugin that drafts a message from staged and unstaged changes and then creates a git commit. The plugin's troubleshooting guide has an entry for the case where `/commit` creates an empty commit, and it identifies the issue as "No changes to commit". Its solution has two steps: make sure that the repository has unstaged or staged changes, and confirm that they exist by running:

```bash
git status
```